Platform administrator Gareth keeps finding that tools on his runner machines log in to internal services with leftover personal tokens, so test results depend on whose token happened to be there. He wants Claude Code sessions to use the team's shared logins instead.

On the self-hosted Agent Proxy, he can strip `Authorization`, which tells the proxy to remove that header. The proxy then removes the session's own `Authorization` header on every request it decrypts. A saved credential that sets `Authorization`, meaning one the proxy adds to requests, is still added, so services with a saved credential keep authenticating. There is a requirement to plan for: if you strip `Authorization`, runners need to register directly. A runner is the pod, VM, or container that registers with Anthropic and takes a session, and by default its registration goes through the proxy.